**Why hiding "review" changed nothing**

Jamal always starts code reviews in Claude Code by typing `/review`. Wanting to hide that command in one project, he put `"review": "off"` under `skillOverrides`, the setting that controls skill visibility, in his project settings. The bundled review skill stayed visible.

In user, project and local settings, Claude Code matches `skillOverrides` entries against skill names only. Jamal's entry would apply to a skill actually named `review`. It doesn't reach the bundled `/code-review`, for which `/review` is only an alias. He needs the skill's own name as the key:

```json
{
  "skillOverrides": {
    "code-review": "off"
  }
}
```

Alias entries reach the underlying skill only in managed settings or a file passed with `--settings`, from v2.1.260, and there they can only restrict it further.